"Always answer in Portuguese here" is the only thing that a cosmetics brand wants Claude to know in its Lisbon sales channel on Slack. No new tools are involved. The platform engineer is about to package that single sentence as a reusable set of access.

A Claude Tag Bundle is the wrong fit. A Bundle is a named set of access with optional instructions, and every place where it is attached shares the same instruction text. Instructions for one Slack channel or one workspace belong in the Claude Tag settings of that channel or workspace, so the engineer should change the Lisbon channel's settings instead.

The brand's infrastructure team already uses Terraform, which gives it another route: Claude Tag can be managed with Terraform. The Claude Tag API itself is in beta and limited to Claude Enterprise organizations.